Someone modernizing a legacy codebase with Claude Code may want to see, while the commands run, where the work stands: which steps are finished, how far each module has progressed, how the code is laid out and what to type next. A view of exactly this can appear beside the transcript, whatever language the system uses. It is the early access live progress pane of code-modernization, a plugin found in the anthropics/claude-plugins-official repository on GitHub.